Don't select **No** on the existing organization's PHI question in the Verification Portal, don't link that organization from a different one, and don't ask for it to be recorded as PHI-free. These instructions are for Claude Platform customers holding both Legacy Zero Data Retention (ZDR) and a Business Associate Agreement (BAA), whose present organization may already contain protected health information (PHI). Their purpose is to keep that organization clear of the no-PHI record tied to the Enterprise Frontier Safeguards (EFS) beta.